**The step-up prompt in the MCP Inspector CLI**

The MCP Inspector CLI's step-up prompt asks before re-authorizing for scopes the current token lacks. It is printed on stderr:

```
Proceed with step-up authorization? [y/N]
```

Answering `y` continues. Piped input such as `echo y | ...` works if it is newline-terminated or stdin closes. `N`, or EOF with no answer, declines. When stdin is not a TTY and sends nothing within 5 seconds, the CLI fails with `auth_required`, a result distinct from an explicit decline. Enterprise-managed step-up skips the prompt.